# Recipe: define a report-writing agent on a Sonnet or Opus model

**Makes:** one agent in Claude Managed Agents (beta, header `managed-agents-2026-04-01`) that has Word and PDF skills plus one custom skill. Skills are reusable, file-based expertise attached when the agent is created.

**Step 1: pick a supported model.** For Sonnet, the choices are `claude-sonnet-5-6`, `claude-sonnet-5-5`, `claude-sonnet-5`, and `claude-sonnet-4-6`. For Opus, they are `claude-opus-5-6`, `claude-opus-5-5`, `claude-opus-5`, `claude-opus-4-8`, `claude-opus-4-7`, `claude-opus-4-6`, and `claude-opus-4-5-20251101`. Fable, Mythos, and Haiku models are also supported.

**Step 2: write each skill entry.** An entry has up to three fields. `type` is `anthropic` for a pre-built skill or `custom` for one authored in your workspace. `skill_id` identifies the skill. `version` is optional.

**Step 3: create the agent.** In the Python SDK, the method is `client.beta.agents.create`:

```python
import anthropic

client = anthropic.Anthropic()

agent = client.beta.agents.create(
    name="Report Writer",
    model="claude-sonnet-5-6",
    system="You write quarterly reports.",
    skills=[
        {"type": "anthropic", "skill_id": "docx"},
        {"type": "anthropic", "skill_id": "pdf"},
        {"type": "custom", "skill_id": "skill_01AbCdEfGhIjKlMnOpQrStUv"},
    ],
)
```

Replace the sample custom ID with the one returned by your earlier `client.skills.create(...)` call. That method is reached without `beta` in its path, unlike the agent call.

**Variations for other SDKs.** The field names change with the language:

| Python | C# and Go | Java | PHP |
| --- | --- | --- | --- |
| `type` | `Type` | `type` | `type` |
| `skill_id` | `SkillID` | `skillId` | `skillID` |
| `version` | `Version` | `version` | `version` |

**Platform note.** On Amazon Bedrock, agents get skills from folders rather than through the Skills API.